**Does a Claude connector have to use OAuth? My API just takes a fixed key.**

OAuth isn't required. An MCP (Model Context Protocol) server, which users see in Claude as a connector, can let Claude in three ways:

1. **OAuth 2.0**, in which every user signs in with their own account.
2. **A static credential**, which Claude attaches as a request header on every call.
3. **No authentication** at all.

A fixed key matches the second option. Choose OAuth 2.0 instead when each person should get in under their own account. One caution before you commit: some of the supported authentication types require you to contact Anthropic to use them, so confirm whether yours is among those.